`stop_reason: "refusal"` can appear on a Claude Haiku 5.5 response, and it comes from the model's safety classifiers. Claude Haiku 5.5 has no server-side fallback, so what happens after a refusal is left to the calling application. Code that uses this model on the Claude API should inspect `stop_reason` and treat `"refusal"` as its own case.